**Long work unlocked, short save locked**

Checking for a saved answer and running a subagent both proceed without any lock in Anthropic's Python orchestration mode example for the Claude API, so parallel workers are not serialized while they compute. Only saving is exclusive. A thread with a finished result takes the lock, rereads the journal of saved results, inserts its entry, dumps the JSON to the journal path with `.tmp` appended, and swaps that file in:

```python
os.replace(temp, JOURNAL_PATH)
```

The swap is atomic on both POSIX and Windows. The lock is a `threading.Lock` named `_journal_lock`, used within `journaled`.